A renovation-estimating tool sends whole floor plans to Claude and asks for room dimensions. The tiny measurement labels are sometimes misread, so the developer has been cutting each plan into pieces by hand before uploading.

A better arrangement on the Claude API is to let Claude do the cropping. Give it a crop tool, meaning a tool that Claude calls to look at one region of an image, or provide the ability as an agent skill. Claude can then "zoom" in on the relevant regions, such as the corner that holds a room's measurements.

Testing has shown consistent uplift on image evaluations when Claude can zoom this way. Anthropic presents it as a further boost on top of the improved vision of Claude Opus 4.5 and Claude Opus 4.6, and publishes a crop tool recipe at https://platform.claude.com/cookbook/multimodal-crop-tool.